`MerchantBackend`, defined in `merchant_agent/backend.py`, is the single backend over which the reference merchant agent in the GitHub repository anthropics/commerce-agents does its work. The agent works with an operator inside that operator's back office. It has five flows, each one a skill in `merchant-agent/skills/`:

```
performance-insights
catalog-listings
inventory-operations
pricing-promotions
marketing-campaigns
```

In these paths, `merchant_agent/` is shorthand for `merchant-agent/core/merchant_agent/` in the repository.